During a periodic review, an administrator of a Claude Console organization might find an invite still pending for someone who no longer needs it, a workspace nobody uses, and a key with a vague name. The invite gets deleted, the workspace gets archived, and the key gets a meaningful name. Workspaces and keys alike should carry clear names and descriptions. The review also covers member roles and permissions, API key usage, every key's `expires_at` value, and periodic key rotation. These habits are the recommended practices for the Claude Admin API.